**ERP record types used by Claude for Manufacturing**

The Claude for Manufacturing plugin uses ten ERP record types, and its `onboarding` skill checks each of them.

| Record type | Used for |
|---|---|
| `item`, `assemblyitem` | every skill: the part master, standard and average cost |
| `salesorder`, `itemfulfillment` | demand, late orders, shipments for containment |
| `purchaseorder`, `itemreceipt`, `vendor` | supplier history, heat and lot receipts |
| `inventorynumber` | lots on receipts and fulfilments |
| `workorder` | production work orders and closed-job actuals |
| `location` | where stock sits, and which locations are this plant |